A Claude user who tries to access certain capabilities might be shown a prompt asking them to confirm who they are. The same prompt can also come up as part of Anthropic's routine platform integrity checks or its other safety and compliance measures. This prompt belongs to identity and business verification, which Anthropic is rolling out on Claude for a few use cases.